Letting members open any Claude Security project in their workspace, even one that is archived or was not shared with them, is the job of the organization's "View all projects" setting. When that setting changes, the Claude Compliance API's activity list at `GET /v1/compliance/activities` includes a `ClaudeOrganizationSettingsUpdated` activity, and its `updates` array contains an entry whose type is `claude_security_view_all_projects_enabled`.